Background agents were added in Claude Code 2.0.60, released December 6, 2025. They are agents that run in the background while the user goes on working. Four days later, on December 10, 2025, Claude Code 2.0.64 allowed both agents and bash commands to run asynchronously and to send messages that wake up the main agent.